A Claude Enterprise (claude.ai) parent organization is absent from Claude Console, and it holds no Admin API keys. That leaves one way for it to reach usage and cost data: an Analytics API key. Claude Enterprise organizations use this key with the beta Usage and Cost Analytics API. They cannot call the legacy Usage and Cost API, whose endpoints `/v1/organizations/usage_report/messages` and `/v1/organizations/cost_report` are supported for Claude Console organizations.